Required, recommended, and conditional: sign-in requests to Claude (a beta feature) have one special authorization parameter at each level. What the app must always state is which sign-in scopes it wants, for instance `openid email`, and that goes in `scope`; an ID token depends on `openid` being present. What it should add is a random value no longer than 512 characters, echoed in the ID token and checked by the app if sent, called `nonce`. What it sends only following a pushed authorization request is the value returned by that endpoint, `request_uri`.